**Q: Am I right that on Dolly a teacher can change Claude's feedback before a student sees it?**

Yes. On Dolly's platform, which uses Claude in Amazon Bedrock to grade work and generate lesson content for UK teachers, the teacher retains full control. Dolly co-founder and CTO Owen Morgan said in Anthropic's case study: "Teachers always have the final say. They can edit any content or feedback before sharing it with students." That editing covers generated content as well as feedback. Morgan summed up the platform's role by saying, "Dolly acts as an assistant, not a replacement."